Exporting `AWS_REGION` does not by itself give a Java application a region for Claude Platform on AWS. The Java SDK, whose `AwsBackend` client is in beta, reads the environment in only one case, when resolution goes through the default AWS Region provider chain. That chain looks beyond environment variables to the AWS config file and EC2 instance metadata. The call that invokes it is `AwsBackend.fromEnv()`.